**Q: I typed the wrong domain into Claude for Government. Can I get rid of it myself?**

That depends on whether it has been verified. If the claim is still unverified, meaning you clicked **Claim** but verification through the DNS TXT record hasn't completed, a tenant administrator can remove it without help. Find the claim on the Identity and access page and click **Withdraw** next to it.

A verified domain is different. Tenant administrators cannot remove one from the page, and you have to contact Anthropic to get it taken off your tenant. That applies to domains Anthropic registered for you during onboarding too, since those are already verified.